Nobody at a small game studio can say who last changed the instructions for their bug-triage assistant. The settings were typed into a Ruby console months ago, and the developer now keeps notes about them in a spreadsheet.

Claude Managed Agents has a recommended approach for this. Agents (the persistent objects that carry a model, a system prompt and tools) and environments are defined as files kept in version control. The `ant` CLI then syncs those files to the platform:

```bash
ant apply
```

The repository's history now records each change, which replaces the spreadsheet. The studio's Ruby code keeps the stored agent ID and passes it to `client.beta.sessions.create`.

Creating these resources in code, with `client.beta.agents.create` and `client.beta.environments.create` from the `anthropic` gem, remains available for cases where they must be provisioned programmatically. Even then, in production the create call belongs in setup and not in the request path.